**Debugging table of the Sentry triage quickstart: network, tools and permissions**

The debugging table in the Sentry triage quickstart (`anthropics/claude-quickstarts`) links symptoms to likely causes. `mcp_egress_blocked_error` means `allow_mcp_servers: true` is missing from the environment's `networking`. A session that never calls a Sentry tool suggests a missing `mcp_toolset`, an `mcp_server_name` that doesn't match the `mcp_servers` entry, or tools disabled in the Console. A 403 inside a tool result points to a grant lacking **Inspect Issues & Events** and **Seer**, or an org rejecting user-bound tokens. A session parked for confirmation has a tool whose `permission_policy` is `always_ask`; set it back to `always_allow` and re-pin.